**Typefully: previews and confirmation before publishing**

Typefully's listing on Claude's marketplace makes two statements about what happens to drafts. First, every draft lands in Typefully with "a realistic preview of exactly how it will look live," ready for the user to review, polish, and publish. Second, "Nothing goes live immediately unless you explicitly confirm it." Both are the listing's own claims about the social media scheduler.